**Starting a Claude Desktop chat with the prompt already written**

Suppose a website or script should drop a user into a fresh Claude Desktop chat with a request already typed out. The text lands in the prompt field, where the person looks it over and sends it. On macOS, Windows, and Linux, the link for this is the new-chat deep link, `claude://claude.ai/new`, with the URL-encoded text placed in its optional `q` parameter:

```
claude://claude.ai/new?q=Summarize%20this%20week%27s%20release%20notes
```

Leaving `q` out still opens a new chat. Keep the prompt under about 14,000 characters, since longer text is truncated.